For the Code with Claude conference session called "Picking the Right Model," Anthropic published hands-on materials in the rightmodel folder of its anthropics/cwc-workshops repository on GitHub. Those materials are unmaintained, and contributions to them are not accepted. The example exercise among them is a Claude Code skill named eval-audit-and-sweep, defined in `.claude/skills/eval-audit-and-sweep/SKILL.md` under the rightmodel folder.